A bicycle retailer's e-commerce manager has just received a complete set of nurture emails from Claude. The third message sounds too stiff to her, and she has nothing planned for people who go on to buy.

Anthropic's Marketing plugin anticipates such follow-ups. After delivering a sequence, its email-sequence skill tells Claude to ask "Would you like me to:" and offer five options. Claude can revise the copy or tone for any specific email, add a branching path for a specific scenario, or create a variation of the sequence for a different audience segment. It can also draft the A/B test variants for the subject lines, or build a companion sequence, such as a post-purchase follow-up after a lead nurture converts.

The manager's concerns match the first and last options. She can ask for a revised tone in email three and a companion sequence for buyers.